**How can I see the Claude Tag settings that actually take effect in each Slack channel, and where each one comes from?**

Add `include_inherited=true` to the beta List Slack Channels request in the Claude API:

```
GET /v1/organizations/claude_tag/slack_channels?slack_workspace_id=T0123ABCD&include_inherited=true
```

With that flag, each channel's `settings` shows what applies in the channel after the settings levels above it are taken into account. Every member of the channel's `sources` object then names the level that the corresponding value comes from. Be ready to handle one failure: if a settings level could not be read, the request fails with HTTP 503 instead of resolving values against that unreadable level.